**Having Claude Code watch a pull request without reviewing it first**

Suppose a pull request is already open on GitHub, GitLab, Bitbucket or Azure DevOps, and you want Claude Code to respond to reviewer feedback and failing checks by pushing fixes, but you don't want the initial review that the `/ship` skill performs. The skill for this is `/steward`, whose full form is `/steward [pr] [+bot]` and whose alias is `/ship:steward`. The watch takes place inside the current session and is ended by typing `/steward stop`.